**Checking a deployment before relying on resumption**

Amazon Bedrock has the restrictions to watch: AWS GovCloud is excluded, and `bedrock-runtime` support covers InvokeModel but not Converse. Beta availability also extends to the Claude API, Microsoft Foundry, Claude Platform on AWS, and both the Google managed and Anthropic managed forms of Claude Models on Google Cloud. Use falls under your agreement with Anthropic (the Commercial Terms of Service, for example) together with the Beta Services section of the Service Specific Terms. The feature in question is Resumable Messages, whose beta header is `resumption-2026-10-08`.